Samuel has persuaded everyone at a Model Context Protocol (MCP) governance working session that the project should add a new step between two contributor levels. He is about to announce the change to his team as final.

The announcement is premature. The MCP Governance Working Group stewards this area, but three kinds of change require Core Maintainer approval: material governance changes, Code of Conduct content revisions, and structural changes to the contributor ladder, the tiers through which contributors advance. Adding a tier is a structural change. Agreement within the Working Group is a starting point, and the change then follows the route in the charter's Authority & Decision Rights. Editorial revisions to existing governance documents, such as typos, clarifications, and link fixes, are different: the group's Leads make those autonomously, with a documented rationale. Samuel should wait for Core Maintainer approval before calling his change settled.